A firm principal once saw a single wrong price distort a client's allocation report, and he asks what screening happens before such figures reach his advisors.

The portfolio-rebalance-review skill of Anthropic's Claude for Financial Advisors plugin puts a data-sanity gate ahead of drift analysis, the comparison of current allocation with targets. The gate has seven checks: Temporal, Magnitude, Aggregation, Reconciliation, Completeness, Staleness and Duplication. Reconciliation compares the holdings total against the reported portfolio value. The same seven checks are run by the `holdings-sanity` subagent or by Claude directly when the subagent is unavailable.

When any check trips, Claude must say so explicitly and state which downstream conclusions, such as drift % or performance %, depend on the suspect figure. The stated aim is that a bad mark, meaning a faulty valuation, never flows silently into the drift table.